**The BotDelegate class in the Zoom plugin's Linux Video SDK example**

The Zoom plugin is a Claude plugin for planning, building and debugging Zoom integrations, kept under `partner-built/zoom-plugin` in the GitHub repository anthropics/knowledge-work-plugins. Its "Session Join Pattern" guide gives a C++ example of joining a Zoom Video SDK session on Linux. The example receives events through a delegate, meaning an object whose virtual methods serve as callbacks for things that happen in the session. The header `BotDelegate.h` defines that object as a class named `BotDelegate`, which inherits publicly from `IZoomVideoSDKDelegate` and overrides its methods.

Five includes open the header: three from the SDK and two standard headers, `<stdio.h>` and `<atomic>`. The macro `USING_ZOOM_VIDEO_SDK_NAMESPACE` follows them, ahead of the class declaration. An excerpt shows the arrangement:

```cpp
#include "zoom_video_sdk_api.h"
#include "zoom_video_sdk_interface.h"
#include "zoom_video_sdk_delegate_interface.h"
#include <stdio.h>
#include <atomic>

USING_ZOOM_VIDEO_SDK_NAMESPACE

class BotDelegate : public IZoomVideoSDKDelegate {
public:
    BotDelegate() : running_(true) {}
    
    bool isRunning() const { return running_; }
    void stop() { running_ = false; }
    
    // Session events
    virtual void onSessionJoin() override;
    virtual void onSessionLeave() override;
    virtual void onError(ZoomVideoSDKErrors errorCode, int detailErrorCode) override;
    
    // (other callbacks omitted here)
private:
    std::atomic<bool> running_;
};
```

The class holds one data member, the private flag `running_`, of type `std::atomic<bool>`. It starts as true when the object is constructed. Other code reads it with `isRunning()` and turns it off with `stop()`.

Three overrides are grouped as session events. Two of them, `onSessionJoin()` and `onSessionLeave()`, take no arguments. The third, `onError`, receives a `ZoomVideoSDKErrors` value called `errorCode` and an integer called `detailErrorCode`.